There is a window between the moment a turn's tools finish and the moment Claude is sent their output, and Ruby code can use it to examine the results. With the Claude API's Ruby SDK tool runner (beta), no dedicated method hands them over. The window opens once `runner.next_message` has returned and closes with the following request. During it, the results sit in a user-role message at the end of the history, found with `runner.params[:messages].last`.

```ruby
runner.next_message
last = runner.params[:messages].last
puts last[:content] if last && last[:role] == :user
```